**Lab exercise: watch Claude's prompt cache fill over two requests (Python SDK)**

In this lab you observe prompt caching in the Claude Messages API through the response's `usage` object. Start with a long prompt in which three `cache_control` breakpoints already mark the last tool in `tools`, the instructions in `system` and the reference documents in `system`. You add the fourth, on the conversation.

**Step 1.** Write the final user message as a list of blocks so that it can carry the marker. Earlier `history` may contain `tool_use` and `tool_result` blocks.

```python
final = {
    "role": "user",
    "content": [
        {"type": "text", "text": question, "cache_control": {"type": "ephemeral"}}
    ],
}
response = client.messages.create(
    model="claude-opus-5-6",
    max_tokens=1024,
    tools=tools,
    system=system,
    messages=history + [final],
)
print(response.usage.model_dump_json())
```

**Step 2.** Record the first result. Expect `cache_read_input_tokens` of 0, with tools, instructions, documents and conversation history all counted in `cache_creation_input_tokens`.

**Step 3.** Within 5 minutes, append the exchange to `history`, move the marker onto a new final user message, and send again. Now `cache_creation_input_tokens` should hold only the previous assistant turn and the new user message, and everything cached earlier should appear as reads.

**Step 4.** Compare `input_tokens` in both printouts. It should be close to 0 each time, since it covers only what comes after the last breakpoint, and that breakpoint is on the final message.

**Pass criteria for any later turn.** Reads cover the conversation up to the previous turn, writes cover the new assistant and user turns, and `input_tokens` stays minimal.